**Q: When is `browser_state` worth sending on ordinary actions like clicks and page reads, and can it list just what changed?**

In the Claude API's browser use tool (`browser_toolset_20260801`), that block reports your browser's tabs. It is optional on every member except the four tab-management ones: `new_tab`, `switch_tab`, `close_tab` and `list_tabs`. For members such as `left_click` or `read_page`, attach it if any of these is true:

- the set of open tabs changed
- a different tab became active
- a tab's title or URL changed
- you have `state_changes` to report, such as an opened tab or a download event

A partial list isn't allowed. Any time the block goes out, `tabs` must contain the complete inventory, unchanged tabs included.